**Q: Our scripts create agents on `claude-opus-4-5-20251101`. Since that's the dated ID, we're safe from deprecation, right?**

No. For Create Agent (`POST /v1/agents`) in the Claude API's Managed Agents beta, both `claude-opus-4-5` and the dated `claude-opus-4-5-20251101` are deprecated, and both will reach end-of-life on January 22, 2027. Using the dated string does not change that deadline.

The recommended migration target is `claude-opus-5-5`. In your scripts, change the `model` value in the request body, or the `id` field if you pass `model` as a configuration object:

```json
{
  "name": "Report builder",
  "model": "claude-opus-5-5"
}
```

More information is available at https://docs.anthropic.com/en/docs/resources/model-deprecations.